Automating routine customer inquiries without losing a company's brand voice or professional standards is the job Anthropic's case study ascribes to Chatbase. A business that wants to offer instant, personalized help over WhatsApp, Instagram, Slack or web chat can run that support through the platform, which relies on Claude for its AI-driven customer service.